**Need to delete a Claude key that spans all our organizations under Centralized Management. Is that on the claude.ai API settings page?**

Go to admin.claude.com. Under Centralized Management, keys that work across all organizations under a parent organization are both created and deleted on the API keys page there, found under **Identity and access**:

```
https://admin.claude.com/api-keys
```

The claude.ai API settings page is where you make Enterprise Admin API keys for a single organization. Check your role too: a key with Compliance API scopes takes a parent organization owner, and a key with group scopes only takes a parent organization owner or admin. Creating such keys requires a parent organization that is enrolled in Centralized Management and includes a Claude Enterprise organization.